Two people split the setup at a small fintech startup. Jun added the repository secrets, and Aaliyah wrote the workflow that lets Claude respond on GitHub through AWS. The first run fails with an authentication error, although the IAM role exists.

One standard check for authentication errors in Claude Code GitHub Actions with a cloud provider is that the secret names in the workflow match the ones added to the repository. Aaliyah's Amazon Bedrock credentials step reads:

```yaml
- name: Configure AWS Credentials (OIDC)
  uses: aws-actions/configure-aws-credentials@v4
  with:
    role-to-assume: ${{ secrets.AWS_ROLE_TO_ASSUME }}
    aws-region: us-west-2
```

Jun saved the role's ARN as `AWS_ROLE_ARN`, so the names differ, and he re-adds it as `AWS_ROLE_TO_ASSUME`. On Google Cloud's Agent Platform, the names to compare are `GCP_WORKLOAD_IDENTITY_PROVIDER` and `GCP_SERVICE_ACCOUNT`. On Microsoft Foundry, they are `AZURE_CLIENT_ID`, `AZURE_TENANT_ID`, and `AZURE_SUBSCRIPTION_ID`.